Claude Duet, an Anthropic research preview powered by Opus 5.5, differs from the Claude app in who makes the first move. The Claude app waits for the user to open a chat and work on something alongside Claude. Claude Duet comes to the user: each morning it says what needs attention, it takes tasks handed to it by message, and it reaches out when one is done or needs approval.